**My token has `org:admin`, so I assumed I could set a federation rule to grant `org:admin` as well. Is that right?**

Not necessarily. The `oauth_scope` body parameter of the Claude API's Update Federation Rule endpoint replaces the space-separated OAuth scopes granted on tokens the rule mints. With an OAuth token, the values you can set are `workspace:developer` or `workspace:inference`:

```json
{"oauth_scope": "workspace:inference"}
```

Setting another scope, `org:admin` included, may need a Console session. The same limit governs which rules you can touch: an OAuth token lets you manage rules whose `oauth_scope` is `workspace:developer` or `workspace:inference`, and rules with other scopes may have to be handled from a Console session.